**What exactly do I hand to our Claude admin?**

*I finished my part: the KMS key exists and I labeled it `anthropic-cmek`. Our admin will add it to Claude Platform on AWS. Is telling her that name enough?*

Send her the key's own ARN. An alias like `anthropic-cmek` is fine as a label, but Anthropic rejects alias ARNs when a key is added for customer-managed encryption keys (CMEK) on Claude Platform on AWS.

You can get the ARN in two places. In the AWS KMS console, open the key under **Customer managed keys** and copy it there. If you used the AWS CLI, it's the `KeyMetadata.Arn` value in the output of `aws kms create-key`. Before you send it, confirm that the key is single-Region, since multi-Region keys are rejected too.